A result cache in Redis that is fail-open, async models written with SQLAlchemy, and an audit table called `VaRJob` are among the parts of pyvar's result storage. That account comes from the description of a Claude skill aimed at contributors to the pyvar codebase. The skill is `pyvar-arch-storage`, shipped in the Pyvar Arch Storage plugin on the Claude marketplace.